**`processing_status` and `request_counts`**

`processing_status` and `request_counts` are two fields in the example response of the Claude API's Retrieve a Message Batch endpoint (beta reference). There, `processing_status` is the string `"in_progress"`. `request_counts` is an object with five numeric entries: `canceled`, `errored`, `expired`, `processing` and `succeeded`. The relevant part of the sample looks like this:

```json
{
  "processing_status": "in_progress",
  "request_counts": {
    "canceled": 10,
    "errored": 30,
    "expired": 10,
    "processing": 100,
    "succeeded": 50
  }
}
```